# Short essay: literals versus builders in the Anthropic SDKs

Anthropic's SDKs can be sorted by how they let a programmer describe a Messages API request. Some accept the fields directly in the call. Java assembles them first.

Python belongs to the direct group. After `pip install anthropic`, the three fields are keyword arguments:

```python
import anthropic

client = anthropic.Anthropic()
message = client.messages.create(
    model="claude-opus-5-6",
    max_tokens=1024,
    messages=[{"role": "user", "content": "Hello, Claude"}],
)
```

TypeScript, installed through `npm install @anthropic-ai/sdk`, passes the same `model`, `max_tokens` and `messages` in an object to `await client.messages.create(...)` on a `new Anthropic()`. Both constructors are called empty.

Ruby reads almost like Python, though it names Claude Opus 5.6 with a constant. The gem arrives from RubyGems through `bundle add anthropic`:

```ruby
require "anthropic"

client = Anthropic::Client.new
message = client.messages.create(
  model: Anthropic::Model::CLAUDE_OPUS_5_6,
  max_tokens: 1024,
  messages: [{ role: "user", content: "Hello, Claude" }]
)
```

Java, published on Maven Central as `com.anthropic:anthropic-java:3.27.0`, uses a builder, an object that collects settings through chained calls and yields the finished parameters at `.build()`. With `com.anthropic.client.okhttp.AnthropicOkHttpClient` imported, along with `MessageCreateParams` and `Model` from `com.anthropic.models.messages`, the request becomes:

```java
var client = AnthropicOkHttpClient.fromEnv();
var message = client.messages().create(MessageCreateParams.builder()
    .model(Model.CLAUDE_OPUS_5_6)
    .maxTokens(1024)
    .addUserMessage("Hello, Claude")
    .build());
```

The role is no longer typed as data. Python, TypeScript and Ruby write `user` beside the content, whereas Java expresses it in the method name `addUserMessage`. The reply follows a similar split: `message.content` in the first three languages, and the call `message.content()` in Java.